Marcus needs two things for his annual review: some text to paste into the self-assessment document, and a tidy attachment his manager can open without installing anything. Running the Receipts plugin in Claude Code gives him both. It writes two files to his home directory. One is a markdown report meant for pasting into a doc or a review. The other is a self-contained HTML receipt that he can open or attach; it has an **Export CSV** button and prints to a clean PDF. Nothing is published anywhere, so both files stay in his home directory until he decides to share them. He runs `/receipts quarter`, pastes the markdown, and attaches the HTML file.